**I'm new to this space. My impression was that AirOps just wants its AI agents to point out where a brand is missing from AI search results, and people handle the rest. Have I got that right?**

That describes the starting point, but the company's stated goal went further. According to Anthropic's case study on AirOps, the company was building toward a future in which its agents move from surfacing gaps in AI search visibility to acting on those gaps autonomously. AI search visibility here means how a brand shows up in AI search. People stay involved in that plan, since AirOps intended to have the right human checkpoints built in. The case study presented this as a direction AirOps was working toward, at a time when its agent runtime was still in alpha.